A fitness app's workout-plan service on Azure Container Apps has several identities attached. Azure hands it a token without complaint, yet Anthropic rejects it, and the token turns out to belong to an identity nobody meant to use.

The service uses Workload Identity Federation (WIF) for the Claude API, where a federation rule matches the managed identity's object ID in the `oid` claim. When a resource has more than one user-assigned managed identity, the token request must pick one:

```
client_id=<IDENTITY_CLIENT_ID>
```

Leaving it out fails in one of two ways. If a system-assigned identity is also enabled, the request silently falls back to it, and the resulting token fails the rule's `oid` match, as happened here. If there is no system-assigned identity, the request fails outright as soon as a second user-assigned identity is attached. Azure recommends always specifying `client_id`.